**Reviewing IAM here. What exactly can the agent's container do in AWS in the riv2025-long-horizon-coding-agent-demo stack, and is any of it scoped?**

The container's permissions come from the Task Role, one of two IAM roles that the CDK stack in this archived Anthropic repository creates (the other is the Execution Role). According to the infrastructure README, the Task Role has three groups of permissions:

- `logs:CreateLogStream` and `logs:PutLogEvents` for logging.
- `cloudwatch:PutMetricData`, scoped to the `ClaudeCodeAgent` namespace.
- `elasticfilesystem:Client*`, scoped to the specific EFS file system.

So the metric and file-system permissions are both described as scoped, one to a single CloudWatch namespace and the other to a specific EFS file system. The README states no scope for the two log actions.